Priya builds a customer help bot on Claude through Google Cloud's Vertex AI. She rewrites her prompt every few days, reads two or three replies, and keeps whichever version feels better that afternoon. She wants a routine that she can run the same way every time.

The routine that fits is a prompt evaluation (eval) workflow, as taught in the Claude Academy course "Claude with Google Cloud's Vertex AI". A typical one has five steps:

1. Draft a prompt.
2. Create an evaluation dataset of sample inputs.
3. Feed the completed prompts through Claude and collect the responses.
4. Feed the responses through a grader that scores them.
5. Change the prompt and repeat.

Each pass gives Priya an average score for one prompt version, so she can compare rewrites by number.